# Questions Business Owners Ask About Large Language Models Like Claude

**What made tools like Claude possible?**
Modern large language models (LLMs), Claude among them, rest on three developments. One is a model design called the transformer architecture. The other two are matters of scale: vast amounts of training data and massive compute.

**How does an LLM learn to be useful?**
It goes through two training stages. In pre-training, it picks up patterns from billions of examples. In fine-tuning, which is the second stage, it learns to follow instructions helpfully.

**If an LLM has seen billions of examples, can I rely on everything it says?**
No. Generative AI has current limits that matter when you put it to work in a business. They include knowledge cutoffs, hallucinations, context window size, and complex multi-step reasoning.

**What do the first two limits look like in practice?**
A knowledge cutoff can show up as outdated information in an answer. A hallucination can show up as a confidently named source that sounds plausible but does not exist.

**Given those limits, what is the best way to use Claude or another AI assistant?**
Pair its strengths with yours. The AI supplies speed and scale. The person supplies judgment, creativity, and oversight. The best applications of generative AI use both sets of strengths together.